**JWKS key mismatch in Kubernetes Workload Identity Federation**

A JWKS key mismatch is the most common Kubernetes-side cause of a failed Workload Identity Federation exchange with the Claude API. The JWKS is the set of keys that Anthropic uses to validate signatures on the cluster's service account tokens. If the federation issuer uses `inline` mode, where those keys are pasted into the issuer's configuration, fetch them again from inside the cluster and update the issuer.

```bash
kubectl get --raw /openid/v1/jwks
```